Each customer of Lena's invoicing product has its own company login system, and her Model Context Protocol (MCP) server must trust the right one for each customer. Her current workaround is a hand-kept list of trusted login systems inside the server code.

Descope handles this as part of the MCP Enterprise-Managed Authorization extension, which passes an ID-JAG (Identity Assertion JWT Authorization Grant) from an identity provider to the server's authorization server. Acting as the MCP server's authorization server, Descope validates ID-JAGs against per-tenant trusted issuers and returns Descope access tokens. A tenant's trusted issuers replace Lena's list.

Descope covers the other role too: its Agentic Identity Hub issues ID-JAGs for agents through token exchange. Both roles are rated Available, which means a production release with no pre-release label.